Marcus wrote a pull request check that asks a narrow question: does this change alter what a user can see? It fires on many pull requests each week, and he wants each one to cost less without dropping the check.

His check is a custom classifier in Claude Approvals (public beta on Team and Enterprise plans), meaning a question in `.claude/classifiers/<name>/def.yml` that a model answers. Runs are billed by tokens to usage credits, and the `model` key picks the model. One way to cut the cost is to choose a lower-cost model, for example by replacing `model: opus` with:

```yaml
model: sonnet
```

The default branch's copy of the definition is the one that runs, so the switch counts once Marcus merges it. After that merge, the classifier runs again at each open pull request's next evaluation.